A property manager who codes on the side wants emails about repairs starred, tagged and left unread so that he sees them in the morning. He expects to wire up a mail client inside his script.

In the email-agent demo from Anthropic's claude-agent-sdk-demos repository, a listener (a TypeScript script that reacts to an email event) doesn't need one. `ListenersManager` passes every handler a `ListenerContext` with `notify`, `archiveEmail`, `starEmail`, `unstarEmail`, `markAsRead`, `markAsUnread`, `addLabel(emailId, label)`, `removeLabel(emailId, label)` and `callAgent`.

```typescript
export async function handler(email: Email, context: ListenerContext): Promise<void> {
  if (!email.subject.toLowerCase().includes("repair")) return;
  await context.starEmail(email.messageId);
  await context.addLabel(email.messageId, "repairs");
  await context.markAsUnread(email.messageId);
}
```

Each email method takes an email ID and forwards the call to the method of the same name on the EmailAPI instance that was injected into the manager's constructor. That instance does the actual mailbox work.